**Enterprise Managed Auth**

Enterprise Managed Auth is an authentication flow that a developer can support in an MCP (Model Context Protocol) server built for Claude. It enables auto-connect, which means an organization can connect its users to the connector without a consent screen. The connector is what Claude's users see when they work with the developer's MCP server.